**Worked example: a test case for a support bot**

The Claude Cookbook's synthetic test data notebook, written in Python with the Anthropic SDK and set to `claude-sonnet-5-5`, demonstrates its method on a prompt template for an Acme Corporation support bot. The template has two variables, `{{DOCUMENTS}}` for the policy FAQ and `{{QUESTION}}` for the customer's message.

In the sample run, Claude's plan first states the template's purpose: accurate, policy-grounded answers that don't invent information. It then considers each variable's real origin and shape. Policy documents would come from the company or a developer, with headings or a Q&A layout, concrete timeframes and fees, several hundred words and a professional tone. Questions would come from a human customer and be short and casual.

The plan also says what makes a question a good test. It should need information from more than one policy section and include a wrinkle, such as a sale item or a return outside the window. That reveals whether the bot reads the policies carefully or just matches keywords.

One generated question follows this closely. A customer bought Acme Rocket Skates about 3 weeks ago, tried them once, thinks they were on clearance, and asks about a return and who pays for shipping. The generated policy allows returns within 30 days, but only for unused items, and clearance items are final sale.

Both values are pulled from the response text, `result`, like this:

```python
extracted_variables = {}
for var in variables:  # DOCUMENTS and QUESTION
    var_match = re.search(f"<{var}>(.*?)</{var}>", result[result.index("<variables>") :], re.DOTALL)
    if var_match:
        extracted_variables[var] = var_match.group(1).strip()
```

The search begins at the `<variables>` tag, and each trimmed value is stored under its variable's name.